**Why the EU AI Act inventory in claude-for-legal works one system at a time**

Anthropic's claude-for-legal repository on GitHub contains a plugin called ai-governance-legal, and that plugin includes a skill named `/ai-inventory`. The skill maintains a register of an organization's AI systems for purposes of the EU AI Act. Each entry carries two assessments. The first is the organization's role toward that system: provider, deployer, importer, distributor, authorized representative or product manufacturer. The second is the system's risk tier: prohibited, high-risk, limited, minimal, GPAI or GPAI+systemic. A user can call it up with requests like "ai inventory", "eu ai act register" or "what systems do we have".

The principle the skill exists to enforce is that "role and tier are per-system, not per-company." One organization may be the provider of System A, the deployer of System B and the importer of System C, and the skill holds that each of those combinations brings a different set of obligations under the Act.

Assessments come from a classification walk-through that fills four fields: `role`, `role_basis`, `tier` and `tier_basis`. The two basis fields record the reasoning, and both are tagged `[verify against current AI Act text]`. The skill explains that the tag is not hedging: the mapping to articles is complex and the Act is still phasing in. Verification belongs to the lawyer.

The inventory stops short of listing obligations. Because the skill regards the article mapping as complex and changing, it does not look duties up in a table. After each write to the inventory, Claude is told to offer to go through the system's obligations in conversation and to point out where the article mapping needs the lawyer's check.